A calendar of recurring chores hangs in the wiki of a translation agency, and the developer who runs its glossary-building agents wants to add whatever will lapse on the Kubernetes cluster. The agents run on self-hosted Claude Managed Agents, installed with the two Helm charts.

Two entries belong on that calendar. The first is the environment key, the credential that the dispatcher presents to the server, which is valid for 365 days. The second is the dispatcher's certificate, valid for 825 days. The dispatcher is the component that polls the server for work and gives each session its own sandbox pod.

Each credential has to be renewed before it expires, so the reminders go ahead of those dates. For the key that the charts created, the renewal window is its last 60 days, and this command shows when it expires:

```bash
kubectl -n cma describe secret cma-environment
```